**An echo endpoint can reveal a hidden secret**

If a service repeats request headers in its response, a key that sandbox code never held can end up within the model's reach. In Claude Managed Agents (beta), code works with a stand-in value, and the real one is inserted into outgoing HTTPS requests bound for permitted hosts only. Permitted means the hosts the credential allows, or every host the environment lets the sandbox reach when the credential's `networking` is `unrestricted`. This placeholder mechanism belongs to vault environment variable credentials, which are not available with self-hosted sandboxes.